The input charge for a later request in a Claude API tool loop covers more than the user's message and the tool results. It also covers the reasoning that Claude did in previous requests of the same assistant turn, meaning the full loop up to Claude's final response. That reasoning is the turn's earlier thinking. Every model keeps it in the context during the turn, and it is billed as input, so a cost estimate for a thinking agent should include it.